Long tool runs and open approval prompts have to be stoppable from outside in a production Claude Managed Agents (beta) client. The TypeScript reference custom tool loop provides for this with an extra argument after the tool name and input, one that the basic streaming loop never passes. Your tool runner and your approval function should each quit their work when it fires. That argument is an `AbortSignal`, handed to `callTool` and to `approvedByUser`:

```typescript
const approved = await approvedByUser(call.name, call.input, signal);
text = await callTool(call.name, call.input, signal);
```